Freelance game developer Oskar pays for Claude Max himself and uses Claude Code with that account to refactor his level editor. Searching for how to remove old sessions, he found Anthropic's help article on deleting data sent via Team and Enterprise plans and started reading, reasoning that coding for clients counts as business use.

That article is the wrong one for him. Anthropic lists Claude Free, Pro and Max as consumer products, and Claude Code falls in the consumer group when an account from one of those plans uses it. Because Oskar runs Claude Code from a Max account, his usage is consumer usage. The Team and Enterprise deletion guidance addresses commercial products such as Claude for Work and the Anthropic API, so Oskar should follow Anthropic's separate guidance for consumer products instead.